**Extra usage from Claude Code's "Heads up" notes**

Several thousand tokens of instructions, plus a reply, are billed in full whenever Claude Code's side agent checks the conversation for something you missed. The conversation and its tool results are handled differently: they come from the session's prompt cache, on the terms that would apply to Claude's next request. Text from your recent notes is sent too. These background requests use the same model as the session and draw on plan usage limits or add to API costs. They occur only while the "You should know" mod, which requires v2.1.287 or later, is enabled.